An intern at a weather-balloon data company has two addresses for self-hosted Claude Managed Agents servers: one running on his own machine without encryption, and one on the office network that a teammate wrote down with `http://`. He wants to know which he can sign in to from the terminal.

`cma-server-admin login` requires the server's URL to be `https://`. Plain `http://` is allowed only to `localhost`, `127.0.0.1`, or `::1`. The server on his own machine qualifies through one of those three hosts. The office server needs an `https://` URL, as in this command, run from the top of the extracted archive:

```bash
./cma-server-admin login https://cma.example.com
```

The command opens the identity provider's sign-in page in a browser and then writes an `ant` CLI profile named `cma-server`. He next sets `ANTHROPIC_BASE_URL` to that same URL, since `ant` can otherwise send requests to `api.anthropic.com`.